A sales engineer at a machine shop wants to see what a customer's request for quote looks like once it has been pulled into one consistent shape, before any price is worked out. The intake form contract in the claude-for-manufacturing plugin, part of the anthropics/claude-plugins-official repository, defines that shape. At contract version 7, it describes the form that the `customer-inquiry-intake` skill emits and the `quote-build` skill consumes in Chain 1, the RFQ-to-quote chain.

Its worked example is a YAML form for a made-up customer, "Example Aerospace". It has one line item, an upper bracket in machined aluminium, which is quotable and also carries a real constraint violation. The form opens like this:

```yaml
contract_version: 7
site: Fairview
customer: "Example Aerospace"
```

The violation is a true position of 0.0005 in requested where the plant has demonstrated 0.002 in on 3-axis milling.